A retail reporting assistant connects Claude to a remote server with a tool that draws sales charts. The tool runs without errors, but Claude only sees a short note where the picture should be, so it can't comment on the chart.

The developer is using the MCP connector, a beta feature of the Messages API that reaches remote Model Context Protocol (MCP) servers without a separate MCP client. Images from tools, such as charts and screenshots, come through only on one connector version. The request must carry `mcp-client-2026-11-21` in the `anthropic-beta` header, with no other MCP beta header beside it:

```python
betas=["mcp-client-2026-11-21"]
```

With that value passed to `client.beta.messages.create` in the Python SDK, Claude receives each image and the response contains it too. Some cases still drop images, including requests to Claude Mythos Preview or to a Claude 4.7 or earlier model.